An unfamiliar status on an end customer's Claude API user profile should be handled as `restricted`, neither `unrestricted` nor `banned`; that rule applies to `enforcement_status`. The entries of `enforcement_actions`, each an open restriction or ban from Anthropic, have their own defaults. Read an unknown `type` as `restriction`, an unknown `reason` as `unspecified`, and an unknown `action` as `null`. These mappings are needed because Anthropic can introduce new values in the enforcement fields.